# Troubleshooting: Claude Code Lost a Detail During a Long Session

**Symptom.** Claude Code displayed "Compacting conversation..." and afterward Claude no longer seemed to have something that came up earlier in the session.

**Likely cause.** The session neared the limit of its context window, the finite space for Claude's working memory. At that point Claude Code compacts automatically, without any command from you. It summarizes the important details and discards unnecessary tool call results to make room. Losing details is a known possible side effect of this process.

**Does running it by hand avoid the loss?** No. The `/compact` command triggers compaction manually and covers everything up to the moment you run it. It is useful when you want space back while preserving a memory of what you worked on, but it is still compaction, and the same risk of dropped details applies.

**What to do**

1. *Record lasting knowledge in CLAUDE.md.* If the missing detail is something Claude should know from one session to the next, add it to your CLAUDE.md file. Claude then has no need to work it out again from nothing.
2. *Move side work out of the main window.* Subagents run in parallel with your main agent, and their context window is completely separate from it. For a task where you want only the result, a subagent does the work and sends back just a summary, which leaves more of the primary context free.